**Choosing a name for a skill served over MCP**

One skill called `anthropic-skills` can cause Claude to hide every skill on an MCP server, because that name is reserved. Allowed names run from 1 to 64 characters and use lowercase letters, digits, and hyphens, with each hyphen single and inside the name. The folder decides the value: a skill at `skill://pdf/SKILL.md` sits in the folder `pdf`, so it is named `pdf`. The server sends this value as `frontmatter.name` in the skill's `skills/list` entry.